**Q: Our team runs everything on Google Cloud. Does Anthropic have any training that covers using Claude there instead of just the direct API?**

Yes. Claude Academy offers a course called "Claude on Google Cloud", which is about using Claude through Vertex AI, the Google Cloud service that the course is built around. Its first module, "Accessing Claude with the API", includes a lesson titled "Vertex AI Setup", placed right after "Accessing the API" and just before "Making a request". After setup, the course moves on to prompt evaluation, prompt engineering, tool use, Retrieval Augmented Generation, Claude's features, the Model Context Protocol, and agents and workflows.